**Creating, fetching and listing beta message batches in Go**

A message batch is created with POST /v1/messages/batches, looked up with GET /v1/messages/batches/{message_batch_id}, and listed with GET /v1/messages/batches. Under the beta namespace of Anthropic's Go SDK, a created or fetched batch arrives as `*anthropic.BetaMessageBatch`, and a listing arrives as a `pagination.Page` of batches. These operations are `New`, `Get` and `List` on `client.Beta.Messages.Batches`.

```go
client.Beta.Messages.Batches.New(ctx context.Context, params anthropic.BetaMessageBatchNewParams) (*anthropic.BetaMessageBatch, error)
client.Beta.Messages.Batches.Get(ctx context.Context, messageBatchID string, query anthropic.BetaMessageBatchGetParams) (*anthropic.BetaMessageBatch, error)
client.Beta.Messages.Batches.List(ctx context.Context, params anthropic.BetaMessageBatchListParams) (*pagination.Page[anthropic.BetaMessageBatch], error)
```